# Worked example: four tool results through `validate_tool_output`

Under the Model Context Protocol (MCP) specification, a tool may publish an `outputSchema`, and clients are asked to validate the `structuredContent` of its results against it. The example Rust client `mcp-client-rust` does this in one method of its `MCPClient` struct. Besides a `reqwest::Client`, an optional session of type `RunningService<RoleClient, ClientConfig>` and a `Vec<ToolDefinition>` of tools, that struct keeps `output_schemas`, a `HashMap<String, Validator>` with one compiled `jsonschema` validator for each tool that has a schema.

```rust
fn validate_tool_output(&self, name: &str, result: &CallToolResult) -> Result<()> {
    let Some(validator) = self.output_schemas.get(name) else {
        return Ok(());
    };
    if result.is_error.unwrap_or(false) {
        return Ok(());
    }
    let Some(structured) = &result.structured_content else {
        bail!("Tool {name} declares an output schema but returned no structured content");
    };
    if let Err(error) = validator.validate(structured) {
        bail!("Structured content from tool {name} does not match its output schema: {error}");
    }
    Ok(())
}
```

Suppose the server offers `get_alerts`, whose schema has an array at its root, and a second tool with no schema.

1. **The second tool returns a result.** The map has no entry for its name, so the method returns `Ok(())` at once.
2. **`get_alerts` fails and sets `is_error`.** The method returns `Ok(())`. Error results are exempt, since what they carry is a message and not data.
3. **`get_alerts` succeeds, but `structured_content` is `None`.** The first `bail!` fires. Declaring a schema and returning nothing structured counts as an error.
4. **`get_alerts` succeeds and returns an object instead of an array.** `validator.validate(structured)` yields an error, and the second `bail!` reports the mismatch along with the validator's explanation.

A successful result whose structured content fits the schema reaches the final `Ok(())`.